Claude Models on Google Cloud (Google managed) lists a single API with OpenTelemetry support: the Messages API. Tracing of that API is available on all models. With OpenTelemetry, a vendor-neutral standard, each request is recorded as a trace whose steps are called spans, and the traces can be viewed in an existing observability platform. Managed Agents is not listed with OpenTelemetry support on the Google managed offering.